Priya has just started as head of marketing at a logistics firm. She has heard that a style guide exists somewhere, along with old pitch decks and messaging notes, but nobody can tell her where they are kept. She wants one overview of what brand material the company already has.

The Brand Voice plugin offers a slash command for this job. Tribe AI built the plugin for Claude Cowork, and it is published in the anthropics/knowledge-work-plugins repository on GitHub. Priya types:

```
/brand-voice:discover-brand
```

The command searches the enterprise platforms she has connected for brand materials and produces a discovery report. Tribe AI's reasoning is that brand knowledge tends to be buried across many tools, so the plugin searches those tools together to distill the strongest brand signals into one current source of truth.